A department head has been asked to explain, in one sentence at a faculty meeting, what a newly adopted research tool is for. He would rather quote its own description than invent one.

The bio-research plugin from Anthropic's anthropics/knowledge-work-plugins repository describes itself in the welcome message that its `start` skill tells Claude to display as the first step of orientation:

```
Bio-Research Plugin

Your AI-powered research assistant for the life sciences. This plugin brings
together literature search, data analysis pipelines,
and scientific strategy — all in one place.
```

That text gives him his sentence. In the plugin's own words, it is an AI-powered research assistant for the life sciences, and it combines three kinds of work in one place: literature search, data analysis pipelines and scientific strategy.